# From the Console's Usage and Cost pages to a query in code

People in a Claude Console organization can already look at spend on the Console's Usage and Cost pages. The Usage and Cost Analytics API, in beta, returns similar data to programs. It fits three kinds of need:

| Need | What the API offers |
|---|---|
| Attribution | Breakdowns by workspace, API key, model, service tier, or the user or service account behind each request |
| Ranking | Top consumers by tokens, requests or cost |
| Trends | Daily, hourly or per-minute buckets for dashboards and finance reports |

**Entry requirement.** A Console organization calls the API with a Console Admin API key or another Admin API credential, such as an access token scoped `org:admin`. Someone with an individual Console account cannot create an Admin API key, and must first set up an organization at `platform.claude.com/settings/organization`.

**A first query.** This Python SDK example combines all three needs on a small scale:

```python
import anthropic

client = anthropic.Anthropic()

rows = client.beta.organization.analytics.usage.list(
    starting_at="2026-09-01T00:00:00Z",
    ending_at="2026-09-08T00:00:00Z",
    time_bucket_width="1d",
    group_by=["model"],
)

for row in rows:
    print(f"{row.group.model} on {row.starting_at}: {row.usage.total_tokens}")
```

The two timestamps enclose the first week of September. Grouping by `model` supplies the attribution and `1d` supplies the daily split. Each model-day with usage becomes a row, and the biggest `total_tokens` prints first.

**Reuse beyond the Console.** The query carries over to a Claude Enterprise organization, since both types share endpoints, parameters and response fields. Enterprise sends a different credential. It can also break cost and token usage down by claude.ai project and project tag for chargeback.